A bookkeeper whose desktop app had been misbehaving decided to wipe it back to a clean state, expecting her Cowork tasks to be waiting on Anthropic's side afterward.

The command she was reaching for is Reset App Data in Claude Desktop, and she should read its confirmation dialog first. Version v4.16336.0 (2026-11-03) changed Reset App Data so that, where the dialog says so, it also deletes the signed-in account's Cowork tasks from Anthropic servers before it resets. If the dialog mentions that deletion and she still wants those tasks, she should not confirm.

Older troubleshooting notes may also send her to a menu item that now has another name. The same release renamed Help > Troubleshooting > Delete Cowork VM Sessions and Restart to Delete Cowork Data and Restart.